During a remote design review at an architecture firm, the host cuts off Kenji's presentation so that a colleague can show her drawings. Kenji's browser keeps showing a "Stop Sharing" button although nothing is being shared, and he reports it to the developer of the firm's in-house tool.

That tool uses the Zoom Video SDK for Web and only updates its state when the user clicks stop. A host, however, may force a participant to stop sharing. The SDK signals this with the `passively-stop-share` event, whose payload is a `PassiveStopShareReason` enum, and the Zoom plugin's screen share guide says to handle it.

The guide's React example resets its `isSharing` state in a listener and removes the listener on cleanup:

```typescript
const handlePassiveStop = () => {
  setIsSharing(false);
};

client.on('passively-stop-share', handlePassiveStop);

return () => {
  client.off('passively-stop-share', handlePassiveStop);
};
```

Once the handler is in place, the button switches back to "Share Screen".